Pratham's Anytime Testing Machine (ATM), a practice assessment system powered by Claude, achieved 90% accuracy in generating questions aligned to Bloom's Taxonomy, according to the Claude customer case study on the education nonprofit. Bloom's Taxonomy is the educational framework for assessing everything from basic factual recall to complex, higher-order reasoning. The 90% figure applies to question generation, which is measured separately from grading.